**Q: One of my claude.ai projects has a main chat with a bunch of threads off it. I heard those can't be imported into Claude Desktop at all. True?**

That holds only for versions before 20.24353.0, which don't import such a project. In Claude Desktop 20.24353.0 or later, running in third-party (3P) mode, a claude.ai project with a main chat and threads arrives as an ordinary project if your export contains it. The main chat becomes a chat, and so does each thread.

An export can leave out projects of this kind, for example those shared with other people. After importing, check that each project arrived, and save anything you need from claude.ai yourself.